**How an MCP server learns a request's protocol version**

Under version `2026-07-28` of the Model Context Protocol (MCP), a server decides request by request whether to accept or reject what it receives. It can do so because each request states its own protocol version. The client places that value in the request's `_meta` field, under the key `io.modelcontextprotocol/protocolVersion`. A request that uses `2026-07-28` carries this entry:

```json
"_meta": { "io.modelcontextprotocol/protocolVersion": "2026-07-28" }
```